# How to Use Readiness During Initial Claude for Government Tenant Setup

These steps are for a tenant administrator bringing up a new Claude for Government deployment. The **Readiness** page lists checks, each describing something the tenant's organizations depend on.

1. **Open the page.** In the tenant admin portal, go to **Settings > Readiness**.

2. **Verify a domain.** The **Register a domain** check is cleared under **Domains**. While no domain is verified, tenant administrators are the only people who can sign in, and they do so by emailed link.

3. **Make sure an active organization exists, then route people to it.** If the tenant has no active organization, create one on the **Organizations** page before anything else in this step. Then add a rule under **Routing rules** that points at an active organization. This clears **Add a routing rule**. Without such a rule, people who have no account yet are turned away.

4. **Arrange funding.** **Fund the billing account** stays unfinished as long as no billing account linked to an active organization has a positive balance. Funding is arranged with Anthropic, so raise it with your Anthropic representative.

5. **Decide whether to connect a directory.** An unfinished **Set up SCIM provisioning** check means that no directory is connected. This one is optional. If you want a directory, connect it under **SCIM provisioning**.

6. **Watch for the dot afterward.** One pass through Readiness during setup is the normal pattern. Come back whenever a notification dot appears on the **Settings** menu, since the dot signals an unfinished required step.